Who can shut off Model Context Protocol (MCP) tools for Claude Managed Agents (beta) across a whole organization? An organization admin can, from the Claude Console. The decision is made for the organization, and sessions that rely on MCP servers feel the result: new ones fail to be created, and existing ones lose their MCP tools. Teams running Managed Agents on Amazon Bedrock do not get this Console control. The setting in question is the one that turns off the MCP connector.